**Files carry over, but do Python variables?**

Two kinds of work can survive from one Claude API request to the next: files in the sandbox and the state of the Python interpreter. Files need only that the later request supply the ID of the container from a previous response. Interpreter state needs more, namely tool version `code_execution_20260120` or newer used with programmatic tool calling. Claude Haiku 4.5 accepts those versions, yet they act like `code_execution_20250825` there. The mechanism behind both is container reuse in the code execution tool, which works until the container expires 30 days after creation.